"There are several rows here. Which one do I switch off?" The message comes from the Primary Owner at a furniture maker, whose Claude Enterprise assistant looks up production schedules through an MCP tunnel. The developer had asked her to retire last quarter's credential.

She is on the right screen: the tunnel's page, opened from **Organization settings > Tunnels** in claude.ai. The rows are connect tokens, the credentials that tunnel clients read at startup. An Owner or Primary Owner picks out the old one by its partial **Token** value, opens that token's three-dot menu, and selects **Revoke**.

Before she clicks, the developer confirms that no install still uses that token, since an install of the tunnel stack disconnects when its token is revoked. A page with a **Beta** badge, **Beta token**, or no **Connect tokens** section belongs to a research preview tunnel, where "Upgrading from research preview" comes first.